**Q: I'm new to the Claude Agent SDK. When my approval callback says yes to a tool call, which arguments does the tool end up running with? I couldn't tell whether I have any say in that.**

By default the tool runs with the input Claude requested. You do have a say: if the allow result from your `canUseTool` callback (`can_use_tool` in Python) contains a modified input, the tool executes with that input instead. The field is `updatedInput` in TypeScript and `updated_input` in Python.

Take a `Write` call, whose input has `file_path` and `content`. Returning the input untouched writes to the path Claude chose. Returning a copy with a different `file_path` in `updatedInput` means the tool receives your path. Before v2.1.207, Claude Code rejected an allow result that left `updatedInput` out.